**Lockfiles in the plugin root and the reviewer hold**

When a user installs a plugin, Claude Code installs the packages listed in a lockfile that sits next to `package.json` in the root of the plugin folder. Four lockfile names count: `bun.lockb`, `bun.lock`, `npm-shrinkwrap.json`, and `package-lock.json`. Because of that install step, the Claude plugin directory always holds such a plugin for a reviewer, however clean its other results are. The finding's title is **Dependencies install from a lockfile**.